# Reference card: switches for third-party deployments in Claude Desktop v7.37095.0

The release of 2026-11-24 brought third-party (3P) deployments some features that waited for an administrator and some behavior that started without one.

## Off until turned on

**Design and Slides (beta).** People make designs and slide decks with Claude and edit them in the app. Both shipped off. Turning them on takes `artifactsEnabled` plus `artifactsDesignEnabled`, `artifactsSlidesEnabled` or both.

**Shared design systems (beta).** A design system gives Claude a brand's colors, type and logos for Design and Slides. Individuals add theirs in Settings. An administrator offers design system plugins to everyone by listing them in `artifactsDesignSystemPlugins`.

## Kept off by the app

**`/ship` and `/steward`.** These commands were new in Claude Code 2.1.331, and the app sets `CLAUDE_CODE_DISABLE_SHIP` to keep them off. A custom launcher that starts Claude Code and clears or filters the environment has to export `CLAUDE_CODE_DISABLE_SHIP=1` after it clears or filters.

## On unless stopped

**The plugin list request.** Within ten minutes of starting, a local Code session asks `api.anthropic.com` for Anthropic's plugin list. Setting `userPluginMarketplacesEnabled` to `false`, or `disableAutoUpdates` or `disableNonessentialTelemetry` to `true`, ends that request and automatic plugin updates.

## Governed partly by a setting

**Code sessions with no folder.** The app creates a private folder for them. Deletion by `codeSessionRetentionDays` usually removes the folder and its files at once. Deletion by a person usually removes them a week or more later, even when that setting is shorter, and a warning first names the files that would be lost.